**Q: I've used Claude Platform workspaces for ages. To target one in the Claude Tag API, does my `wrkspc_` ID go in the header or in `slack_workspace_id`?**

Neither. The word "workspace" is shared, but the concepts are not. Claude Tag is a claude.ai product, unrelated to the Claude Console and to Claude Platform organizations, workspaces and API usage.

The Claude Tag API, a beta for Claude Enterprise organizations only, ignores the `anthropic-workspace-id` header, because nothing in Claude Tag belongs to a Claude Platform workspace. An ID starting with `wrkspc_` is likewise unrelated to the Slack workspace IDs used here. Those start with `slws_` when the Claude Tag API issues them, and with `T` (or `E` for an Enterprise Grid) when they are Slack's own.